Event organizers who want to handle their event operations end-to-end through Claude can find a connector for that purpose in the Claude marketplace. Its page, at claude.com/marketplace/plugins/rsvpify, carries an "Add to Claude" option. The connector belongs to RSVPify, an event operations platform, and it links Claude to the work an organizer runs inside RSVPify.